**I was under the impression that plugins in Claude Code only take effect once I run `/reload-plugins` myself. Is that always so?**

Not always, because Claude Code applies some plugin changes without you asking. If a plugin has a `command` source, Claude Code can reload that plugin itself. And when you install a plugin through the `/plugin` interface, Claude Code can activate it as part of the install. Activation isn't guaranteed, so read the install summary, which states whether it happened. Even for ordinary changes in the `/plugin` menu, you don't need to type `/reload-plugins`, since Claude Code runs it when you close the menu. That run still stops with a warning if it would trigger a full re-read of the conversation.